A Claude API user profile with an open ban reads `banned`, whatever else is open, because that rule is checked first. Next comes `pending`, which needs four conditions together: an open restriction that an identity check can clear, a check submitted by the end user, a review by Anthropic still in progress, and no open action whose `reason` is `account_compromise`. Any remaining profile with an open action reads `restricted`, and one with no open action reads `unrestricted`. This value is the profile's `enforcement_status`, which the `user-profiles-2026-09-04` beta header and earlier ones omit.